# Design note: fail-closed startup in Claude Code

**Context.** Claude for Teams and Claude for Enterprise organizations can deliver policy as server-managed settings, which Claude Code fetches at startup and caches.

**Default behavior.** If the startup fetch fails, the CLI carries on with cached settings that haven't expired, subject to exceptions, and the cached values it withholds pending server confirmation remain withheld until a fetch succeeds. With an expired or absent cache, a developer on a saved Team or Enterprise claude.ai login usually can't start. A session that does start can run without server-managed settings, while still applying endpoint-managed settings (those deployed to the device through MDM or a managed settings file).

**Stricter option.** One key stops clients from starting on cached or absent policy:

```json
{
  "forceRemoteSettingsRefresh": true
}
```

In a session that fetches server-managed settings, the CLI then blocks until a fresh fetch completes and exits if it fails. A session that doesn't fetch them starts without waiting.

**Placement.** A server-delivered value is read from the cached settings, so it depends on the cache. Setting the key in an MDM profile or the system `managed-settings.json` as well keeps it active without the cached copy and enforces it on first launch, before any payload has arrived. This works because the key is an exception to normal precedence: Claude Code honors it when any admin-controlled managed source sets it, even alongside a cached server-managed payload.

**Risk.** An unreachable `api.anthropic.com` makes the CLI exit at startup, and users cannot start Claude Code. Network policy must allow that host before the key is enabled.

**Recovery path.** `claude auth` subcommands such as `claude auth login` are exempt from the check, so a user whose expired credentials broke the fetch can re-authenticate.